**Q: Sizing a big codebase job. How much can Claude Fable 5.1 take in and write out, and is Mythos 5.1 any bigger?**

The two models launched on September 1, 2026 with matching figures:

| | Claude Fable 5.1 | Claude Mythos 5.1 |
|---|---|---|
| Context window | 1M tokens by default | 1M tokens by default |
| Max output | 128k tokens | 128k tokens |
| Adaptive thinking | Always on | Always on |

Claude Mythos 5.1 gives you no extra room on either limit. The 1M token context window is the default on both. Plan for thinking as well, since adaptive thinking is always on for Claude Fable 5.1 and Claude Mythos 5.1.